When many agents are working in Claude Code, as can happen with dynamic workflows (a research preview as of June 30, 2026, able to spawn hundreds of agents), a per-agent view of token usage is available. Any agent can also be stopped whenever the user chooses. The command that displays token usage agent by agent is `/workflows`:

```
/workflows
```